A birdsong identification app has Claude write friendly descriptions of each species. One of its maintainers, an ornithology researcher, also compares model-written descriptions across years and has a baseline built on `claude-3-7-sonnet-20250219`. In late February 2026, both the app feature and her comparison script failed on every call.

Claude Sonnet 3.7 was one of two models that Anthropic retired on February 19, 2026, the other being Claude Haiku 3.5. From then on, all requests to Claude Sonnet 3.7 returned an error. The two uses called for different responses. For the app, the recommended upgrade was Claude Sonnet 4.6. For the study, which depends on the original model, there was the External Researcher Access Program, through which researchers could request ongoing access after this retirement. It was a request process, so access was something she had to ask for.